`GET /v1/compliance/organizations/{organization_id}/settings` and `GET /v1/compliance/organizations/{organization_id}/security_posture` (the Security posture endpoint) are exceptions in how the Claude Compliance API reports unaccepted credentials. When a request has no API key, or has a key that is neither a Compliance Access Key nor a Console Admin API key, these two respond with status 401 and type `authentication_error`. Other Compliance API endpoints answer the same request with a 404 `not_found_error` whose message is just `Not found`.